An operations lead at a law practice is reading up on AI tools for lawyers. He keeps hearing that such tools borrow ideas from software engineering, and he wants to know which everyday tasks a builder actually redesigned that way. He would also prefer to see a tool running instead of only hearing it described.

Jakob Emmerling's Code with Claude session, "What legal agents inherit from coding agents: lessons from Legora," addresses both wishes. Emmerling is a Staff Software Engineer at Legora. According to the session description, Legora rebuilt three areas of its legal-AI agent around coding-agent principles: document editing, linting, and bulk review. The session also included a live demonstration of the agent. A recording is offered on the session's page on claude.com, where the operations lead can go to hear Emmerling explain how those three areas were rebuilt.